Eight client releases from October 21, 2026 shared one default. The TypeScript and PHP SDKs reached 1.0.0; the Python, Go, and Ruby SDKs and the `ant` CLI reached 2.0.0; the Java SDK reached 3.0.0; and the C# SDK reached 13.0.0. Upgrading a Claude integration to any of these versions changed which API version it sent by default. That version was `2026-10-21`, which Anthropic released for the Claude API on the same date.